**I'm designing my first MCP client and staring at a blank screen. How do apps usually let people find and attach resources?**

Resources in the Model Context Protocol (MCP) are read-only data that a server offers as context, and a handful of interaction patterns are common for them:

- Tree or list views, which let people browse a familiar folder-like structure.
- Search and filter interfaces for locating a specific resource.
- Automatic context inclusion or smart suggestions, driven by heuristics or AI selection.
- Manual or bulk selection, for adding one resource or several.

You can also build a resource picker with previews, or plug resources into an existing file browser or data explorer. MCP requires none of these specifically, so the choice belongs to your application.